When a tool on a Model Context Protocol (MCP) server needs credentials for an outside service, the server has preparation to do before it sends the user anywhere. Acting as that service's OAuth client, it produces the authorization URL, and afterward it records internal state tying the pending request to one particular user's identity. These are the first two steps of what the MCP 2026-07-28 specification calls external (third-party) authorization, a flow started through URL mode elicitation, in which a server points the user to an external URL.